The NASA Exoplanet Archive, operated by Caltech, provides one of three open datasets that learners can pick in the visualization lesson of AI Fluency for Scientists (beta) on Claude Academy. The file is a spreadsheet of every confirmed planet outside our solar system, covering size, mass, orbit and distance. Anyone who publishes from this data should credit the archive.